Dele administers a workspace in an OpenText delivery product, where testers, designers and managers have different permissions. A tester wants to connect an AI assistant, and Dele asks two things: how does the assistant sign in, and can it change items that the tester could not change herself?

The Claude marketplace listing for OpenText SDP, the official Model Context Protocol (MCP) server for OpenText delivery products, answers both in one sentence: "Authentication uses OAuth 2.1 or API access keys, so every action respects the user's existing workspace permissions."

Two sign-in methods are therefore available, OAuth 2.1 and API access keys. On the second question, the listing's claim is that the permissions already set in the workspace govern each action. The server offers both read and write access, and by that claim the tester's assistant reads and writes only within what the tester is already permitted to do.